`aws-external-anthropic:ListModels` is the action that the Anthropic Terraform provider documentation says to allow when the provider runs against Claude Platform on AWS (`platform = "aws"`). The provider needs it in order to check the `workspace_id` set in the provider block. The same documentation says that the IAM role used for these runs should be limited to the workspaces and actions that your configuration needs.